**The `uv run` entry for Python MCP servers in the Claude plugin directory passes `--directory ${CLAUDE_PLUGIN_ROOT}`. Doesn't that stop my server from finding the user's project?**

It doesn't, because the server has another way to locate the project. `${CLAUDE_PLUGIN_ROOT}` is the plugin's installation directory, set by Claude Code, so this option starts your server inside the plugin folder:

```json
"--directory", "${CLAUDE_PLUGIN_ROOT}",
```

Starting there keeps `uv` from picking up a Python interpreter or a file from whatever folder the user has open. When your server needs the user's project, have it read the `CLAUDE_PROJECT_DIR` environment variable, which Claude Code sets for the server. Leave `--directory` in the entry and use that variable for project paths.